# Postmortem template, filled in: a help desk bot forgets its customer

**System.** A help desk bot on the Claude API uses `claude-opus-5-6`, message threads (append-only conversations stored by the API) and threshold compaction, a beta feature that summarizes the conversation when input tokens reach a trigger. Its `compact_20260112` edit sets `pause_after_compaction` to `true`.

**Failure 1: a 404 right after the summary.** The bot saved the `id` of the response that carried the `compaction` block and continued from it. Neither that response nor the messages of its request are stored, so the continue request returned a 404 error.

*Fix:* start a new thread whose first message is an `assistant` message holding only the block, and continue from the `id` of the new thread's first response.

**Failure 2: an empty conversation.** In one case the block's `content` was `null`, meaning that no summary was written. The bot opened a thread from it anyway. The API ignored the block without an error, and the new thread held none of the history.

*Fix:* inspect every response for a `compaction` block, since the thread acts normally until the trigger is reached. At the trigger the API stops with `stop_reason` `"compaction"`, or `"refusal"` if safeguards blocked the summary, so `stop_reason` alone is a poor test. Never restart from `null` content.

**Failure 3: a replay that began too early.** Recovering from a later 404, the bot resent its whole archive.

*Fix:* after a restart, the local copy of the conversation begins at the `assistant` message containing the block, and replay starts there.

**Open risk.** The bot plans to adopt async tools. A thread begun from a summary cannot accept the later results of a tool call that is still running.